A front-end developer at a museum is adding live curator talks to the museum's site. She has the join credentials from her server and now wonders which package to import and what must run in the browser before anyone can enter the call.

Pattern 3 of the guide "Retrieve Meeting Details and Subscribe to Events", in the partner-built Zoom plugin from anthropics/knowledge-work-plugins, imports `ZoomMtg` from `@zoom/meetingsdk`, the Zoom Meeting SDK. It preloads the SDK with `ZoomMtg.preLoadWasm()` and `ZoomMtg.prepareWebSDK()`, then calls `ZoomMtg.init()` with three settings:

```javascript
import { ZoomMtg } from '@zoom/meetingsdk';

ZoomMtg.preLoadWasm();
ZoomMtg.prepareWebSDK();

ZoomMtg.init({
  leaveUrl: window.location.origin,
  patchJsMedia: true,
  leaveOnPageUnload: true,
  success: () => {
    // Join meeting
  },
  error: (err) => {
    console.error('Init error:', err);
  }
});
```

In the example, the join call goes inside that `success` callback.